Products, invoices, payments and other commerce information stored in GoHighLevel can be reviewed from Claude, provided the workspace is an authorized one. The MakeBox for GoHighLevel plugin, which links the GoHighLevel CRM to Claude, sets aside one of its bundled skills for this commerce and finance review. Its name is makebox-ghl-commerce-finance.